**Building an internal form that collects key details for Claude Platform CMEK. Same input fields for every cloud?**

The fields depend on the cloud, so the form should branch. When you add a customer-managed encryption key (CMEK) through the Admin API, `provider_config` always carries `type`, and the rest varies. AWS takes one value, `kms_arn`. Google Cloud also takes one, `key_name`, holding the full key resource name. Azure takes three: `vault_uri`, `key_name`, and `tenant_id`. As Python dictionaries for `client.organization.external_keys.create()`:

```python
aws = {"type": "aws", "kms_arn": "<key-arn-from-create-key-step>"}

gcp = {
    "type": "gcp",
    "key_name": "projects/<your-project-id>/locations/<region>/keyRings/<your-keyring-name>/cryptoKeys/<your-key-name>",
}

azure = {
    "type": "azure",
    "vault_uri": "https://<your-vault-name>.vault.azure.net/",
    "key_name": "<your-key-name>",
    "tenant_id": "<your-tenant-id>",
}
```